An open-source subtitle editor lets users reach Claude through their own cloud accounts. Its maintainer is writing the install notes and has been hunting for a separate Python package for each cloud.

There is just one package. All six platform client classes are part of the base `anthropic` package, and what differs is the pip extra that brings in each client's dependencies:

- `AnthropicBedrockMantle` and `AnthropicBedrock` (Amazon Bedrock): `pip install "anthropic[bedrock]"`
- `AnthropicAWS` (Claude Platform on AWS, client in beta): `pip install "anthropic[aws]"`
- `AnthropicVertex` (Claude Models on Google Cloud, Google managed): `pip install "anthropic[vertex]"`
- `AnthropicGoogleCloud` (Claude Models on Google Cloud, Anthropic managed, client in beta): `pip install "anthropic[google_cloud]"`
- `AnthropicFoundry` (Microsoft Foundry): no extra dependencies

Each class is imported the same way, as in `from anthropic import AnthropicFoundry`. Foundry users are the only ones covered by `pip install anthropic` alone.